Tomás is writing an iPad app in Swift that turns field notes from bird surveys into summaries. He wants help calling Claude, and he worries that every example will arrive in Python or TypeScript, which he can't use.

The `claude-api` skill, an open-source Agent Skill bundled with Claude Code, still helps him. Its supported languages are Python, TypeScript, C#, Go, Java, PHP, Ruby and cURL, so Swift counts as unsupported, as do Rust and C++. For those three languages the skill provides cURL or raw HTTP examples in place of SDK documentation.

Tomás types `/claude-api` in Claude Code and describes the summary feature. The examples he receives show the HTTP request itself, and he reproduces that request in his Swift networking code.